**`page` in the Claude Enterprise cost report**

`page` is the optional pagination parameter of `GET /v1/organizations/analytics/cost_report`, the legacy Claude API endpoint that reports USD cost over time for Claude Enterprise organizations using a `read:analytics` API key. Its value is a cursor taken from the `next_page` field of a previous response. The cursor is an opaque string, so it is copied as received and is not a page number.

```
GET /v1/organizations/analytics/cost_report?starting_at=2026-03-01T00:00:00Z&page=<next_page value>
```